Before approving a new connection between the company's finance platform and Claude, an IT administrator at a logistics business wants a complete inventory of the tools it offers. The Brex integration for Claude, listed in the Claude marketplace under "Intelligent finance automation," names ten tools:

```
get_card_by_id
get_expense_policy
get_reimbursement_payout_date
get_user_by_id
get_user_myself
list_my_cards
list_my_expenses
list_my_limits
list_users
list_users_by_name_or_email
```

Five of the names begin with `get_` and five begin with `list_`. Going by their names, they cover cards, expenses, limits, the expense policy, reimbursement payout dates and users. The administrator can copy this list of ten into her review notes as the tool set that the Brex listing in the Claude marketplace shows.